**Our portfolio system gives an account's current value and can produce reports. Surely Claude can work out performance or allocation from that, at least roughly?**

The Claude for Financial Advisors plugin from Anthropic forbids it. Its file `partials/rules/report-only-systems.md`, written for portfolio systems that return no structured holdings, states that a current value "is not holdings, performance, allocation, drift, gains, fees or flows." None of those seven things is ever to be inferred from the current value, and none is to be inferred from a report either. Claude can look up the current value without confirmation, but holdings themselves have to come from the advisor as an upload, an export or a paste.